**Q: Wedia plus Claude: image descriptions in English only?**

A: No. Wedia's system can automatically generate image descriptions in over 20 languages, according to Anthropic's case study on the digital asset management provider. Claude's multilingual capabilities were a key factor for Wedia, since they let it better serve multinational enterprise clients. Captions and metadata are translated as well. Olivier Grenet, Wedia's CTO and co-founder, said: "Claude allows all this information to be brought together in several languages. The translation tools provided through Claude automatically translate the caption and metadata into multiple languages."